# Troubleshooting: duplicate or misnamed Claude Tag bundles

These entries cover the Claude Tag API, a beta for organizations on a Claude Enterprise plan. A bundle is the container of credentials, domains and other resources that gets attached to a Slack channel.

**The create request timed out or returned a `5xx` error.**
Don't resend it immediately. Bundle names aren't unique, so two bundles can share a name, and a blind retry can leave you with a duplicate. Wait a minute, list your bundles, and send the request again only if the bundle is missing.

**The bundle was created, but nothing changed in Slack.**
That is expected. `POST /v1/organizations/claude_tag/bundles` takes a `display_name`, plus an optional `description` and `instructions`, and produces an empty bundle that applies nowhere. Adding contents and attaching it to a channel are separate steps.

**Two bundles have the same name and a script can't tell them apart.**
Use the `id`, not the name. The create response is an object with `"type": "bundle"`, an `id` like `capp_011CZkZjLP1cWxj5EtMmdgbq`, `display_name`, `description`, `instructions`, `created_at` and `updated_at`. Later requests address the bundle by that `id`.

**The name is wrong.**
Post the new name to the bundle's own URL, with the `id` in `BUNDLE_ID`:

```bash
curl -X POST \
  "https://api.anthropic.com/v1/organizations/claude_tag/bundles/$BUNDLE_ID" \
  -H "content-type: application/json" \
  -H "x-api-key: $ANTHROPIC_API_KEY" \
  -H "anthropic-version: 2026-10-21" \
  -H "anthropic-beta: experimental-claude-tag-2026-10-21" \
  -d '{"display_name": "Support and billing tools"}'
```

This won't erase the description, because omitted fields keep their current values. The same request updates `description` or `instructions` when you include them.